The asset-comps writing style guide in Anthropic's anthropics/life-sciences repository handles conflicting sources with one instruction: cite both and explain. Its sample shows a press release and a trial registry disagreeing on enrollment, with the registry figure chosen:

```markdown
The press release reports [200 patients](source1), while ClinicalTrials.gov shows [180 enrolled](source2).
The registry figure of 180 is used.
```

For ranking sources by quality, the guide follows the priority order in `00-research-standards.md`, so that research and writing resolve conflicts the same way.